Mei, a technical writer, asked Claude Code to restructure a long README. The last paragraph of the reply appeared, and a moment later her home internet went down. She was not sure whether to trust the text or ask for it all again.

She can keep it. Timing decides how Claude Code treats a failure, and this one arrived after Claude had finished the response. For a dropped connection at that point, Claude Code makes no retry: it holds on to the complete response and closes the turn in the normal way. A server error or a stalled stream arriving at the same late moment gets the same treatment.

This differs from a failure in the middle of an unfinished response. In Mei's case nothing was cut off, so there is nothing to resend.